**Briefing: the Claude Design update of June 17, 2026**

Anthropic posted an entry to the claude.com changelog on June 17, 2026, labeled Beta and titled "Claude Design now follows your design system". Its one-line summary names three capabilities: Claude Design keeps to a user's components across projects, it supports editing on the canvas, and it hands off to Claude Code.

*Changes to the design work.* Adherence to a design system is the headline change. Since the update, Claude Design keeps to the user's design system across projects. Users can also make edits directly on the canvas. According to Anthropic, the product now connects to more of the tools that people use as well.

*Changes to where it is found.* The update gave Claude Design a new home in the Claude desktop app, where it sits in the sidebar.

*Changes to how usage is counted.* Claude Design now shares usage limits with the rest of a user's work in Claude. Design work and other Claude work therefore count against the same limits.

| Area | State after June 17, 2026 |
|---|---|
| Design system | Followed across projects |
| Editing | Done directly on the canvas |
| Integrations | Connects to more tools |
| Handoff | To Claude Code |
| Location | Sidebar of the Claude desktop app |
| Usage limits | Shared with other work in Claude |